**Q: Which Claude API analytics calls let me slice tokens and dollars by dimension over a stretch of dates?**

A: Use this pair from the Claude API's beta organization analytics endpoints:

```
GET /v1/organizations/analytics/usage
GET /v1/organizations/analytics/cost
```

Get Token Usage By Dimension, at `/usage`, returns token usage across a date range, broken out by dimension. Get Cost By Dimension, at `/cost`, returns cost in USD across a date range with the same kind of breakdown. Both span a range of dates, unlike the connector, skill and plugin analytics endpoints, which each report on a given day. Watch the names: `/analytics/usage_report` and `/analytics/cost_report` are different endpoints, and Anthropic marks those two as Legacy.